A `(filename, file)` tuple is how the Anthropic Python SDK preserves a file's path within a plugin in `client.organization.plugins.create()`, the create method of the Claude Enterprise Plugins API. A bare file object would go out under its base name only. This call uploads two files into a named marketplace:

```python
import anthropic

client = anthropic.Anthropic()

with (
    open(".claude-plugin/plugin.json", "rb") as manifest,
    open("skills/account-research/SKILL.md", "rb") as skill_md,
):
    plugin = client.organization.plugins.create(
        files=[
            (".claude-plugin/plugin.json", manifest),
            ("skills/account-research/SKILL.md", skill_md),
        ],
        marketplace_id="marketplace_01Lp8uM5qS1yG6tV3aW4kQ7r",
    )
```